A meal-planning chat app written in TypeScript has grown a pile of bookkeeping code. It tracks which messages were already uploaded, strips the instructions from later calls, and remembers a special header. The developer wants to delete all of it.

The app is hand-rolling message threads, a beta Messages API feature that keeps a conversation on the server for a short time. The SDK thread helper does this work. It adds the `message-threads-2026-08-12` beta header to every request that uses the thread. On the first turn it creates the thread, which carries the full conversation, `system`, `tools`, and this field:

```json
"thread": {"type": "create"}
```

On later turns it continues the thread, sending only the new messages and omitting `system` and `tools`:

```json
"thread": {"type": "continue", "previous_message_id": "<previous id>"}
```

The thread keeps the `system` and `tools` values from the create request.